Last month a robotics team renamed a repository, and now Pavel's script, which compares repository names against Claude Code access grants, reports a grant for a repository that seems not to exist. One row even shows a bare number where a name should be.

He should match on IDs. In the Compliance API (GET `/v1/compliance/activities`), the `ccr_agent_proxy_profile_created` activity records a new agent proxy profile, a reusable bundle of access policy. In each `github_access` entry, `repo_ids` holds numeric GitHub repository IDs in the same order as `repos`. These IDs are the authoritative identity of the repositories that the profile can read and write to, and access is enforced against them.

The owner/name strings in `repos`, populated when `access_mode` is "list", are display-only labels resolved when the event was recorded, so they may lag a rename. A repository whose name is unavailable is listed by its numeric ID, which explains Pavel's bare number.